**Six tool calls in a row, reasoning still in context**

An inventory agent on Claude Haiku 4.5 can run six tool calls and still have the turn's thinking blocks available, although this model strips earlier thinking by default. Stripping, and the prompt cache miss that begins at the first thinking block, occur only when the user side sends something other than tool output. The message that avoids triggering it is the `tool_result`, which continues the current turn. The same default applies to Claude Sonnet 4, Claude Sonnet 4.5, Claude Opus 4 and Claude Opus 4.1 wherever a platform still serves them.